**Design note: an agent that mixes Claude models, a non-Claude model and late-arriving tools**

This design targets the Claude API with preserved thinking, where replayed `thinking` blocks must pass a prefix check confirming that the preceding conversation is unchanged. The primary model is Claude Fable 5.1.

**Turns answered by a non-Claude model.** Such turns leave earlier Claude thinking valid under these conditions: they go after the existing history, they are ordinary assistant messages made of `text` and `tool_use` content without `thinking` blocks, and nothing earlier is modified. Thinking that Claude Fable 5.1 produces after one of these turns stays valid too. The adapter for the outside model therefore only appends.

**Tools that are not needed at the start.** Inserting a plain tool later would break the check. Two properties help. First, a tool declared with `defer_loading: true` is excluded from the tool comparison up to the point where something references it. Second, under the `inline-tools-2026-09-15` beta, a definition can be delivered by appending a `tool_addition` that carries it, which avoids `tool_schema_changed` and `tool_set_changed` breaks.

**Upgrades on a secondary route.** Some conversations begin on Claude Haiku 5.5 or Claude Sonnet 5.5 and move to Claude Opus 5.5, which reads their blocks. The design does not treat that move as a reset, since a history edit made before the switch still fails the prefix check on the stronger model.

**Monitoring.** Measurement covers all turns of any mixed-model conversation. A move down to a model that cannot read the existing blocks can mask an edit for a single request, so sampling the switch turn alone would undercount breaks.